**Finding history edits before they cause errors**

Client-side compaction is one way an application changes earlier content between requests. Rewriting old messages and rebuilding `system` or `tools` are others. On Claude Fable 5.2, each of these makes the thinking blocks after the change invalid, and a later request that returns one gets a 400 error unless `prefix_mismatch_behavior` is set to `"drop_block"`. If you construct `messages` yourself, keep the history append-only and run a test with `claude-fable-5-2`. The entries to fix, every one of them, are named `prefix_binding_mismatch`.